An agent definition that names its Model Context Protocol (MCP) servers does not need to contain their secrets. Claude Managed Agents, where the MCP connector is in beta, splits the setup between the agent and its sessions. The developer declares the servers on the agent. Credentials arrive separately, with every session supplying them by pointing to a vault. The vault reference is the mechanism that leaves secrets outside the definition.